An audiovisual technician looks after dozens of conference rooms and would like to set up the apps on each room's controller from one script rather than room by room. He needs to know which permission that call is paired with. The granular-scopes reference in the Zoom plugin, part of Anthropic's knowledge-work-plugins repository, has a Room Apps table under Zoom Rooms with a single row. The endpoint "Config Zoom Room Controller Apps" requires the granular OAuth scope `zoom_rooms:write:zoom_apps:admin`. Read piece by piece, `zoom_rooms` is the product, `write` is the action, `zoom_apps` is the resource, and `:admin` is the suffix. The reference lists no plain form and no `:master` form of this scope for that endpoint.